Create Skill Version, a beta method of the Claude API, can be called with curl against `api.anthropic.com`. The command declares a multipart form, sets `anthropic-version` to `2026-10-21`, passes the API key as a bearer token and attaches a file under `files[]`. `$SKILL_ID` holds the identifier of the skill.

```bash
curl https://api.anthropic.com/v1/skills/$SKILL_ID/versions \
    -H 'Content-Type: multipart/form-data' \
    -H 'anthropic-version: 2026-10-21' \
    -H "Authorization: Bearer $ANTHROPIC_API_KEY" \
    -F 'files[]=@/path/to/file'
```